**Q: I only set `ANTHROPIC_DEFAULT_OPUS_MODEL` for Claude Code on Agent Platform. Which model handles background work like session titles now?**

Your Opus model does. On Google Cloud's Agent Platform (formerly Vertex AI), background tasks normally run on the default Sonnet model, but they follow the primary model once you select one. Setting `ANTHROPIC_DEFAULT_OPUS_MODEL` without `ANTHROPIC_DEFAULT_SONNET_MODEL` counts as a selection, since a project that steers its own Opus may not have the built-in Sonnet model enabled. The other ways of selecting are the `--model` flag, the `ANTHROPIC_MODEL` variable, the `model` setting, and a session that Claude Code starts on the model set with `ANTHROPIC_DEFAULT_MODEL`. If you want Haiku for background tasks, set `ANTHROPIC_DEFAULT_HAIKU_MODEL` to a model ID available in your project.